**Case study: tracing where a long Claude Managed Agents session spent its budget**

Mateo's literature-review agent paused at its budget, the spending cap set on the session, earlier than he expected. He wanted two answers: what the work had cost, and which model requests had consumed the most tokens.

The first answer was already in his logs. His client had been reading the session stream, and the pause arrived there as `session.thread_status_idle`, then `session.usage`, then `session.status_idle` with `stop_reason: budget_reached`. The middle event reported the final cost of the work that hit the cap, so he did not have to fetch anything else.

That event is cumulative, however, and could not show how usage was spread across requests. For that, Mateo listed the session's events with `GET /v1/sessions/{id}/events` and kept those of type `span.model_request_end`. Each has a `model_usage` field intended for cost tracking and efficiency analysis. One looked like this:

```json
{
  "cache_creation_input_tokens": 0,
  "cache_read_input_tokens": 6656,
  "input_tokens": 3571,
  "output_tokens": 727
}
```

This request read 6656 tokens from the cache and added none to it, with 3571 input tokens and 727 output tokens. Putting the four counts for every request into a table showed which requests were the largest.

Partway down the event list he found `agent.thread_context_compacted`. The platform emits it when the conversation history has been summarized to fit the context, and its `pre_compaction_tokens` value shows how much was squeezed. Mateo marked that point in his table so that he could compare the requests made before the summary with those made after it.